An owner who wants a plain-English account of the month to share with an accountant, plus a flag on anything odd in the numbers, can get both from one workflow. It works by comparing the company's books with Stripe and Shopify. Anthropic offers this as the close-the-books workflow, one of the ready-to-run workflows in Claude for small business.